**Max subscriber here. Which toggle do I need for Skills in Claude, and where is it?**

Open Settings > Capabilities and check that Code execution and file creation is enabled. That location applies to the Free, Pro, Max and Ultra plans alike.

A skill is a packaged approach to a task, such as your report format or analysis framework, that Claude loads when the task comes up. Skills run in Claude's secure sandboxed computing environment, which is why they depend on this setting. Team and Enterprise plans work differently: there, an organization Owner controls the setting, along with Skills themselves, in Organization settings.